"Console on your server" refers to a webpage served by a self-hosted Claude Managed Agents server, at the address its API also uses. Its view is limited to what that server holds. Despite the similar name, it is separate from the Claude Console, which is the site at platform.claude.com. If your API is at `https://cma.example.com`, this console is at `https://cma.example.com/`.